The first request from a new dashboard at a bike-sharing company is almost ready. Its developer wants the panel to show the latest thing that happened in the company's Claude organization, and she has added her key but isn't sure what else the call needs.

That data comes from the Activity Feed of the Compliance API, the Claude Platform interface for reading an organization's activity events. Besides the credential, each Compliance API request must carry an `anthropic-version` header whose value is an available API version, for example `2026-10-21`. The rule covers every endpoint under `/v1/compliance/*`.

With a key that has the `read:compliance_activities` scope, this cURL call returns the most recent event:

```bash
curl --fail-with-body -sS \
  "https://api.anthropic.com/v1/compliance/activities?limit=1" \
  -H "x-api-key: $ANTHROPIC_COMPLIANCE_ACCESS_KEY" \
  -H "anthropic-version: 2026-10-21"
```